For a nightly report, QA engineer Kwame wants success and error counts for any batch of API calls, including an empty one. His current Python summary method reads counters off the client object, so he cannot hand it a chosen list.

A static summary method solves this. Claude wrote one in the Claude Cookbook recipe "Memory & context management with Claude Sonnet 4.6" (published May 22, 2025), while reviewing an async client with its memory tool, a file-based store for notes across conversations. `get_summary` is a `@staticmethod` that takes the results as a parameter and has no dependency on instance state:

```python
@staticmethod
def get_summary(results: List[FetchResult]) -> Dict[str, Any]:
    successes = sum(1 for r in results if r.is_success)
    errors = len(results) - successes

    return {
        "total_responses": len(results),
        "successful": successes,
        "errors": errors,
        "success_rate": successes / len(results) if results else 0,
    }
```

`FetchResult` is the dataclass for one request's outcome. Kwame calls `AsyncAPIClient.get_summary(results)`, and an empty list gives a `success_rate` of 0.